**We rolled our Claude Platform on AWS app out to a second AWS account. Identical code, but there every call dies with a federation error. The first account is fine.**

The second account most likely hasn't had outbound web identity federation enabled. Claude Platform on AWS needs that enabled once per AWS account, so the work you did in the first account doesn't cover the new one. Until it is enabled, every request from that account fails with a federation error.

Enable it in the second account, and make it a standard step before the first request in any account that hasn't used Claude Platform on AWS yet. An account that has only run Claude through Amazon Bedrock may never have done this, because Bedrock doesn't require the step.